Async tools are the latency lever for a custom tool that takes minutes to run inside a Claude API agent loop. They apply to a particular place where time is lost: the gap between model calls, spent waiting on a slow tool. One warning goes with them. If the tool has side effects, or its calls have a required order, its output needs to be handled safely.